# Troubleshooting: the cost search skipped a cheaper Claude configuration

**Symptom.** An eval-driven search over Claude model tiers and effort levels has finished, and a cell (one tier at one effort) that was never run later proves cheaper while still meeting the quality floor. The search prunes cells projected to cost more than the incumbent, the passing leader with cost c*, so the fault usually lies in the projection or in c*.

**Cause 1: the token profile came from the wrong effort.** A projection multiplies the tier's token prices by a measured token profile, and that profile must match the candidate's effort. Borrowing the incumbent's higher-effort profile for a low-effort candidate inflates the estimate by roughly the effort ratio. One measured case came out 2.8× too high, and redoing it with a matched profile showed the candidate cheaper than the incumbent. *Fix:* recompute from a low-effort cell's profile, then re-admit the cell. Pruning only defers a cell, so recalibrated projections can bring it back.

**Cause 2: the incumbent passed by luck.** A single fortunate run set c* and cut out the true winner. A failure on the tier below does not validate the pass above it. One measured winner went from 11 of 20 to 6 of 20 on an identical configuration. *Fix:* give any cell whose margin over the floor is within the noise bar, the run-to-run variation, a second run before c* changes.

**Cause 3: the cost-plausibility screen excluded the tier.** A tier moved above the grid has one way back, the extension trigger. It fires when the top row fails at low effort and that row's passing cells cost about as much as the extension tier. *Fix:* project the extension's low-effort cell with a matched profile and probe it before stopping.